The Documentation standard for Task 2 (Financial Modeling) of the initiating-coverage skill, in Anthropic's GitHub repository anthropics/financial-services, has four parts. Assumptions are documented with their rationale in blue text cells with comments, blue being the color for hardcoded inputs. Data sources are noted in cell comments or in a notes section within the tabs. Complex calculations are explained with comments, and the methodology is described.